To tie a Claude API federation rule to one GitHub repository, you need two numbers from GitHub. Running `gh api repos/<owner>/<repo> --jq '.id, .owner.id'` outputs the repository's ID, followed by the ID of its owner. Declare them as string variables in Terraform even though they are numeric. In the Anthropic Terraform provider they become the `repository_id` and `repository_owner_id` claims of an `anthropic_federation_rule`.